**When a gap between two language scores is noise**

A difference smaller than about 1 percentage point should be treated as measurement noise. Claude Fable 5.2 scores 99.6% of its English result in French and 99.5% in German, for instance, and that gap does not show one language ahead of the other. Comparing across models is also ruled out, since the figures are intended for comparing languages within one model and not for ranking models. Both cautions apply to Anthropic's Global-MMLU multilingual scores for Claude.